# Questions and answers on running the claude-quickstarts OpenShell demo

These answers concern the anthropics/claude-quickstarts demo that runs Claude Managed Agents sessions in NVIDIA OpenShell sandboxes.

**Why is the walkthrough called `setup-skill.md`?**
`ant apply .` treats a directory containing `skill.md` as a skill resource, so the file has a different name. To use it as a Claude Code skill in any session, copy it to `~/.claude/skills/openshell-sandbox/SKILL.md`. It still runs from the demo directory.

**Can a redelivered work item replace a sandbox while a policy hook is deciding?**
A policy hook is the program named in `ON_WORK_HOOK` that chooses each session's policy. While it decides, `on-work.sh` holds a per-session `flock` lock under `ON_WORK_LOCK_DIR`, so a redelivered item cannot replace a sandbox in which another run is starting a worker.

**Which other variables go with a hook?**
`SANDBOX_BASE_URL` is the API as the sandbox reaches it and defaults to `ANTHROPIC_BASE_URL`. `SANDBOX_MAX_IDLE` defaults to `60s`, and `SANDBOX_APP_LABEL` defaults to `shs-openshell`.

**Is there an existing hook to study?**
Yes, `openshell-policy/`, next to the demo directory. It grows, promotes and shrinks each kind of agent's policy inside a signed ceiling, and `openshell-prover`, OpenShell's policy comparison tool, decides every change.

**Why did a sandbox disappear with its `/workspace`?**
One cause is the `Error` state. The agent runs as the same user as the process that holds the sandbox open. Killing that process puts the sandbox in `Error`, and `on-work.sh` then deletes it.

**How are old sandboxes cleared?**
They are cleared by hand, since stopped ones are never removed automatically. This command deletes all of them, including running ones, together with their logs:

```sh
openshell sandbox delete $(openshell sandbox list --selector app=shs-openshell --names)
```